**Why a listed plugin id can be skipped when ordering mods**

A plugin id placed in a mod-ordering list in Claude Code managed settings is passed over when that plugin doesn't count as the organization's own. The lists are arrays of strings written as `plugin-name@marketplace-name`, for example `acme-guard@acme-tools`, and neither has a value by default. This rule and format apply to both ordering keys: `prependPlugins`, for mods that run before user-installed mods, and `appendPlugins`, for mods that run after them.